The chat in a multiplayer racing game sends every questionable line to three human moderators, and their queue keeps growing. Blocking everything questionable would silence harmless banter. Asking Claude, through the Claude API, to assign each message a risk level gives the team a more flexible option than a single yes-or-no verdict. With a scale of 0 (no risk), 1 (low), 2 (medium) and 3 (high), the surrounding system can filter content automatically or flag it for human review. This Python sketch reads the `risk_level` field from Claude's parsed JSON reply; the two helper functions belong to the game:

```python
risk_level = assessment["risk_level"]
if risk_level == 3:
    block_message(message)
elif risk_level == 2:
    send_to_review_queue(message)
```

Changing these thresholds adjusts how aggressive the moderation is. Another arrangement blocks high risk messages automatically and flags users for human review once they have many medium risk messages.